While wiring a sales assistant to a CRM's MCP server, a developer looks for somewhere in the server declaration to paste an OAuth token, and begins sketching a cron job to renew it.

Claude Managed Agents has no such field. An agent's `mcp_servers` array declares only `{type, name, url}` and carries no auth. Credentials live in vaults, which are separate resources for storing them.

The setup has three parts. The agent (the saved configuration) declares the CRM server's type, name and URL. The developer stores the credential in a vault with the SDK's beta method `client.beta.vaults.credentials.create`. Each session, meaning each run of the agent, attaches the vault through `vault_ids`.

The cron job can be dropped, because Anthropic refreshes OAuth tokens automatically using the refresh token stored with the credential.